**Q: I'm writing a small wrapper around Claude's Messages API that triggers on-demand compaction. How many beta headers should my config carry for it?**

One: `compact-2026-09-04`. No other beta header is listed as required for on-demand compaction, the beta feature where your application picks the moment Claude summarizes a conversation.

Your wrapper should attach the header in two places. The first is the compaction request itself, whose body includes this parameter:

```json
"compaction": {"type": "summarize"}
```

The second is every later request that carries the signed `compaction` block Claude returned. That block holds the summary and sits first in `messages`, so the header stays in use for as long as your requests include the block.